# Configuration review: a profile edit that won't fix Claude Desktop on 3P

**Proposed change.** Users of Claude Desktop on third-party (3P) can't sign in to the LLM gateway. The change adds this key to the managed profile:

```text
inferenceCredentialKind: "interactive"
```

**Review comments.**

1. *Start with the exact message.* Gateway troubleshooting begins with what the app shows, which places the problem among sign-in, certificate, model picker, context window and Auto mode errors. Here users see `no credential configured for provider "gateway"` together with `bootstrap response failed validation`. It is a sign-in error, and the second phrase shows that the app gets its configuration from a bootstrap server's response.

2. *The key is right and the location is wrong.* With a bootstrap server, a copy of the key in the managed profile has no effect. The server has to return `inferenceCredentialKind: "interactive"` in its response, and users then quit and reopen Claude Desktop.

3. *Confirm which bootstrap server this is.* If it is a Claude apps gateway, the gateway sets the connection keys in its response itself, and the key can't be added through the gateway's configuration. Earlier versions of that gateway send `inferenceGatewayAuthScheme: "sso"` instead of `inferenceCredentialKind`. One fix is to upgrade the gateway to the current Claude Code version and then quit and reopen the app. The other is to move Claude Desktop to a version that reads `inferenceGatewayAuthScheme: "sso"`.

**Outcome.** The profile edit is rejected in favor of a change to the bootstrap response or one of the two upgrades.